Priya leads engineering at a twelve-person startup where most new code is drafted by AI agents. Her team ships quickly, and she wants to ship faster still, so she opens the Claude Marketplace to see whether anyone offers cloud infrastructure meant for agents that write code.

Niteshift appears there under the label "Agent Cloud Platform," marked "Powered by Claude." The company describes its product as a cloud agent platform and as "the cloud development stack built for every coding agent." Its stated audience is fast-moving AI-native teams, meaning teams that build their work around AI, and its stated purpose is to increase product velocity, the pace at which a team gets product changes out. Priya's team matches that description, so Niteshift's listing is aimed at her situation. These descriptions are Niteshift's own account of its product.